The `20250124` tool versions for the Claude API, released February 24, 2025, separated the text editor and bash tools from the computer use system prompt. Their beta header requirements differed:

- `bash_20250124` kept the functionality of the previous bash version and needed no beta header.
- `text_editor_20250124` kept the functionality of the previous text editor version and needed no beta header.
- `computer_20250124`, the updated computer use tool, required the `computer-use-2025-01-24` beta header.